**Self-test: webhook-triggered workers in Claude Managed Agents**

Cover each answer, then check it. The exercises concern self-hosted workers (beta, header `managed-agents-2026-04-01`) and Anthropic's sample handler in the Python SDK.

**1. A verified delivery arrives whose `event.data.type` is not `session.status_run_started`. What does the handler send back?**
It returns 200 with `{"status": "ignored"}` and starts no work. For the matching event, it returns 200 with `{"status": "ok"}`, but only after the queued work has finished.

**2. Write from memory the loop header that drains the queue.**

```python
async for work in client.beta.environments.work.poller(
    environment_id=environment_id,
    environment_key=environment_key,
    block_ms=None,
    reclaim_older_than_ms=2000,
    drain=True,
    auto_stop=False,
):
    ...
```

Here `client` is an `anthropic.AsyncAnthropic` instance, and the ID and key identify and authenticate the environment. Check that `drain` is `True` and `auto_stop` is `False`.

**3. Which method receives each `work` item, and what are its four steps?**
The method is `handle_item()`. It downloads skills, runs the tool calls, posts results back, and then returns.

**4. A colleague ports the handler to TypeScript and another to Go. What is that method called there?**
TypeScript spells it `handleItem()` and Go spells it `HandleItem()`.

**5. Fill in the body of `shutdown()`, given a set named `inflight` that holds the running tasks.**

```python
async def shutdown() -> None:
    for task in inflight:
        task.cancel()
    await asyncio.gather(*inflight, return_exceptions=True)
```

**6. What is the final line of that function waiting for?**
It waits for the cancelled tasks to end. During that time a work item still in progress can upload its changed memory files and remove its store directories, all before the process exits.